**An EFS bucket change is not immediate**

A bucket change in Enterprise Frontier Safeguards (EFS, in beta) doesn't take effect right away. After you move a workspace to a new customer-owned Amazon S3 bucket, new Sealed Safety Data can still go to the old bucket for a while. That remains possible even after objects start arriving in the new bucket. Keep both the old bucket and Anthropic's access to it, because removing either one early can lose new data.